Not every response belongs in the history of an agent that uses async tools on the Claude Messages API. One with no content blocks is skipped. So is one that ended for an unexpected reason, such as reaching the token limit partway through a tool call, and in that case the loop also halts. The first test looks at whether `content` is empty. The second reads `stop_reason`, where only `tool_use` and `end_turn` let the loop proceed and `max_tokens` does not.

```python
def add_response(content):
    if content:  # leave an empty response out of messages
        messages.append({"role": "assistant", "content": content})
```